Hana's editor underlines the return statement in her new listener for the email-agent demo from anthropics/claude-agent-sdk-demos. A listener is a TypeScript script that handles an event such as incoming mail, and hers returns only `{ executed: true }` after labeling a client's message.

The type that she must satisfy is `ListenerResult`. As the demo's UI State and Components Specification defines it, two fields are required: `executed`, a boolean, and `reason`, a string. Hana's return value lacks `reason`. A third field, `actions?: string[]`, is optional and lists the email actions that the listener took.

```typescript
return {
  executed: true,
  reason: 'Labeled a client email',
  actions: ['labeled:Clients']
};
```

When her listener decides to do nothing, it still supplies both required fields, with `executed: false` and a `reason` that explains the skip. In that case she can leave `actions` out.